Of the two Google Cloud offerings for Claude, one matches the Claude API's model ID format in both eras of naming. Dateless IDs of the 4.6 generation and later follow `claude-{name}-{major}[-{minor}]`, and dated IDs of earlier models follow `claude-{name}-{major}-{minor}-{YYYYMMDD}`. The Google managed offering differs, because it puts `@` before the date. The offering that matches in both cases is Claude Models on Google Cloud (Anthropic managed).